A configuration-change test of a Keycloak realm for self-hosted Claude Managed Agents grants has five parts:

1. Make the change in Keycloak.
2. Have the test agent call a tool.
3. Look for the expected text in the session's deployment log.
4. Undo the change.
5. Confirm that the same call now works.

The call in step 2 and the call in step 5 each need a new session and a vault credential with every scope.